# Four Misconceptions About Claude Thinking Settings in Java

Each belief below concerns the `.thinking(...)` call on `MessageCreateParams.Builder` in the Claude API Java SDK, which configures the reasoning Claude does before it responds.

**"Any model will stop thinking if I send `ThinkingConfigDisabled`."** Claude Opus 5.6, Claude Sonnet 5.6 and Claude Opus 5.5 will not. They answer that config with a 400 whatever the effort level, from `LOW` through `MAX`. Capping their reasoning with a thinking budget is refused with a 400 too.

**"Then I can drop `.thinking(...)` to get a non-thinking reply from those models."** Dropping it changes nothing. Thinking is always on for all three, so an absent call behaves like `ThinkingConfigAdaptive`, the mode in which Claude chooses how much to think. What a caller can adjust is depth, through effort:

```java
.outputConfig(OutputConfig.builder()
    .effort(OutputConfig.Effort.LOW)
    .build())
```

**"Claude Opus 5 follows the same rule as Opus 5.5."** Opus 5 is more permissive. It takes `ThinkingConfigDisabled` at `HIGH` effort or below. The 400 appears only when disabled thinking meets `XHIGH` or `MAX`, so a request at either of those levels has to leave thinking on.

**"Token budgets were removed for the whole 4.6+ range."** Claude Opus 4.6 and Claude Sonnet 4.6 are the exception. On these two, `ThinkingConfigEnabled` with `budgetTokens(N)` is deprecated and has not been removed. Deprecation still points away from it, and the mode to use on Opus 4.6 and Sonnet 4.6 is adaptive:

```java
.thinking(ThinkingConfigAdaptive.builder().build())
```